A lawyer who works mostly in tribal court reads the setup choices (small firm, large firm, in-house, government) and finds that none describes her work. The `/regulatory-legal:cold-start-interview` skill, from the Regulatory Counsel plugin in Anthropic's claude-for-legal repository, anticipates this. It lists tribal court alongside international arbitration, public international law, amicus-only, academic consulting, pro bono panel, military justice and maritime as practices that may not match its categories.

In such cases the skill tells Claude to invite a description in the user's own words: what she does, who for, which jurisdictions and forums, and what the work looks like. Claude skips or adapts questions that don't apply, builds the profile from that description, and flags which template fields were filled, adapted, or left empty.

The skill's stated reasoning: "A profile built from a forced fit is worse than a sparse profile built from what's actually true."